Location decides whether a manual attach or detach of most Claude Tag Bundles succeeds. On a workspace, channel, or group direct message it is refused, as is deleting a Bundle still attached to one of them. Elsewhere, such as the Slack defaults on Claude Tag's **Slack** page in claude.ai, it goes through. Claude Tag read-only mode sets these rules for every Bundle except the on-call Bundle and a channel's own Bundle. The related Claude Tag API is in beta for Claude Enterprise organizations only.